On claude.ai, the two types of Agent Skills ask very different things of the user. Pre-built Skills, Anthropic's packages for PowerPoint, Excel, Word and PDF tasks, are active when you create documents and require no setup. Custom Skills come with three requirements: you upload them as zip files, your plan is Pro, Max, Ultra, Team or Enterprise, and code execution is enabled.